`room:master`, Zoom's classic OAuth scope for viewing and managing a sub account's Zoom Rooms information, also covers Digital Signage management. Its associated APIs add, update and delete content folders and library playlists, update the attributes of content items and delete content items. Add a digital signage URL and Update E911 digital signage are on the list as well, according to the scopes reference in the Zoom plugin from anthropics/knowledge-work-plugins.